**What a skill version delete request must name**

Deleting a skill version through the Claude API takes two pieces of information: which skill is meant, and which of its versions should be deleted. Both travel in the URL path as strings. The skill's unique identifier fills the `skill_id` parameter, and the value identifying the version fills the `version` parameter, giving `DELETE /v1/skills/{skill_id}/versions/{version}`. These are the two path parameters of Delete Skill Version, an endpoint in the beta API reference.